**Q: Users say the camera light stays on after they leave our Zoom Probe SDK diagnostics page. How do I shut everything down properly?**

This matches what the Zoom plugin's Probe SDK troubleshooting guide, in Anthropic's knowledge-work-plugins repository, calls residual resource usage after diagnostics. Its symptoms are a camera indicator that remains active and memory or network usage that persists after leaving the page. The guide gives three checks. Call `stopToDiagnoseVideo` and/or `releaseMediaStream`. Call `stopToDiagnose` on early exit. Finally, call `cleanup()` on route or page teardown.